**Q: I'm new to the Bedrock route for Claude Managed Agents and a bit lost on headers. Which Anthropic-specific ones does the agent listing call take, and what do I put in them?**

List Agents on Amazon Bedrock (`GET /anthropic/v1/agents`, in beta) accepts two Anthropic headers, and both are marked optional. `anthropic-version` takes a single string, while `anthropic-beta` takes an array of values. The documented example request sends these:

```
anthropic-version: 2026-10-21
anthropic-beta: managed-agents-2026-04-01
```

The dates differ on purpose, so copy each one exactly: `2026-10-21` is the value of the version header, and `2026-04-01` is part of the beta name `managed-agents-2026-04-01`. That same example handles authentication separately, by signing the request with AWS SigV4.